**Q: If we uninstall the Claude app from our Slack workspace, what gets wiped? Do the summaries and canvases it posted vanish too?**

Uninstalling removes the Claude app from Slack and deletes the workspace's Claude data on Anthropic's side, with the same effect as disconnecting the workspace from the Claude console. Whatever Claude posted in Slack, including messages, canvases and files, remains there under your workspace's own retention settings.

Enterprise Grid has an exception. The deletion applies when the app was installed on an individual workspace and you uninstall it there. If the Grid is connected to Claude and an org-wide installation also includes that workspace, Claude keeps working in it and the data might not be deleted.